**Thinking titles (`display: "titles"`)**

Thinking titles are short labels that say what the model is working on. With `display: "titles"`, Claude Sonnet 5.6 can stream them through the Claude API so that your interface can show progress. The titles take the place of the thinking summary instead of accompanying it. The feature is in beta on Claude 4 and later models.